A developer building an internal report for a podcast-transcription service asks for ten rows of Claude usage, loops over the result in Python, and sees far more than ten lines printed.

This is how the beta Usage and Cost Analytics API works through the SDK and the `ant` CLI. Both fetch the remaining pages as the results are read. The `limit` parameter therefore sets only the page size. It does not cap the total number of rows.

```python
client = anthropic.Anthropic()

rows = client.beta.organization.analytics.usage.list(
    starting_at="2026-09-01T00:00:00Z",
    ending_at="2026-09-08T00:00:00Z",
    time_bucket_width="1d",
    group_by=["model"],
    limit=10,
)

for row in rows:
    print(f"{row.starting_at} {row.group.model}: {row.usage.total_tokens}")
```

Here each page holds up to ten rows, and the loop continues through later pages until every model-and-day row has been read. No hand-written paging code is needed. To see only ten rows, the developer stops reading after the tenth.